Changing the code or skills inside a plugin and choosing whether Claude loads that plugin in Slack are two jobs with two APIs. Contents, uploads, and the organization's plugin listing go through the Plugins API. The choice of what loads is a list held by a Claude Tag Bundle, which attaches to Slack channels and workspaces, and reading or replacing that list is the work of the Bundle plugins endpoints in the beta Claude Tag API, offered to Claude Enterprise organizations only.